In the outreach-composer skill of Anthropic's Small Business plugin, Apollo or Clay can, when connected, fill in contact and company detail such as role, tenure, company size and tech stack. Such specifics can make a thin hook usable, a hook being the particular reason for writing to a given prospect, and they help keep a message from reading as generic. The skill is explicit that this is enrichment data and does not count as a hook on its own.